**Q: How big should I let a tool response get before it swamps my agent's context?**

Anthropic's "Building Effective AI Agents" guide suggests capping tool responses at a manageable size, offering "something like 25,000 tokens" as an example figure, to prevent context exhaustion. The number is a rough guide and not a fixed rule. Along with the cap, the guide says you should consider building pagination, range selection, filtering and truncation into your tools, each with sensible defaults. This advice appears in its discussion of context management for hierarchical multi-agent systems, where an orchestrator agent coordinates specialists and its context can overflow.